**Q: I assumed every mouse action in the Claude API's beta browser toolset ends in a click. Is that true? I want the pointer to rest on a menu item and do nothing else.**

No, that assumption is mistaken. The beta Messages reference for the Claude API lists a browser action called `hover`, and its job is to move the cursor somewhere without clicking. The destination can be a coordinate or an element on the page. Its input type is `BetaBrowserHoverInput`. Clicking belongs to other actions in the same toolset, such as `left_click`, which left-clicks at a viewport coordinate or on an element by reference. For placing the pointer over your menu item with no click, `hover` is the action that fits.